Whether `gh`, the GitHub command-line tool, is installed and authenticated, which repos it lists, and where the API rate limit stands are all examined by a single skill on the Claude marketplace. That skill takes its runtime into account, and when it runs as a Claude Code cloud Routine it relies on native `gh`. It is called `github-cli-health-check`, and it is the only skill that comes with the GitHub CLI Health Check plugin.